**Q: We deliver settings to Claude Desktop on 3P through a bootstrap server. For Claude Models on Google Cloud (Anthropic managed), which values count as needing user consent?**

Five of them are keys that require user consent when they come through a bootstrap server:

- the project ID, `inferenceAnthropicGoogleCloudProjectId`
- the workspace ID, `inferenceAnthropicGoogleCloudWorkspaceId`
- the OAuth client ID, `inferenceVertexOAuthClientId`
- the credentials file path, `inferenceVertexCredentialsFile`
- the helper script path, `inferenceCredentialHelper`

Which ones your configuration contains depends on the authentication method. The project and workspace IDs appear in every setup, whereas the OAuth client ID and the two paths belong to specific methods.